**Q: Everything we build lives on AWS. Can we get schema-shaped responses from Claude there, or would it be some preview-level thing?**

You can, and it isn't a preview. The feature is called structured outputs: you send a JSON schema with the request, and Claude's response follows it. On Amazon Web Services it has stable status in three places:

- Amazon Bedrock
- Amazon Bedrock (bedrock-runtime)
- Claude Platform on AWS

A job such as sorting customer feedback by category, tags and sentiment can therefore run on any of the three. Platform support is one condition and model support is another, so also pick a model that supports structured outputs, for example `claude-opus-5-6` or `claude-sonnet-5-6`.